A solo developer is building a backend that makes several Zoom API calls in a row. Some customers grant her app only part of the access it asks for, and she wonders whether Zoom has a built-in switch that lets the rest of the sequence carry on.

The partner-built Zoom plugin for Claude, in the `anthropics/knowledge-work-plugins` repository, addresses this in its authorization-patterns reference with a pattern called graceful degradation. When a token holds only some of the scopes (OAuth permissions such as `meeting:read`) that a chain needs, optional steps are skipped and a required step stops the chain.

This is code she writes herself. The reference states that its patterns "are not Zoom's internal authorization mechanisms" and that they are examples of how to structure authorization logic in her own backend. The example function is `executeWithDegradation(operations, accessToken)`, and each operation she passes in is marked `required: true` or `required: false`.